**The Claude Desktop key `strictPluginOnlyCustomization`**

`strictPluginOnlyCustomization` is a Claude Desktop on 3P key that requires Claude Desktop 19.56994.0 or later. When its list holds `"mcp"`, Code sessions receive Claude Code's own `strictPluginOnlyCustomization` set to `["mcp"]` as managed policy, which a separately deployed Claude Code policy can replace. The session then doesn't load MCP servers that users define on Claude Code's side. Update all devices first, because on an earlier version the key can turn off other settings.